**Q: We're using Entra ID sign-in for Claude in Microsoft Foundry. The Anthropic SDK bundles whatever that needs, I assume?**

Not in Python, TypeScript, Go, Java, or Rust. For Microsoft Entra ID authentication in those languages, you install the Azure Identity library alongside the Anthropic SDK.

```bash
# Python
pip install azure-identity

# TypeScript
npm install @azure/identity

# Go
go get github.com/Azure/azure-sdk-for-go/sdk/azidentity

# Rust
cargo add anyhow azure_core azure_identity
```

The Rust command adds `anyhow` and `azure_core` along with `azure_identity`. In Java, add `com.azure:azure-identity` to your Gradle or Maven build, using the latest version on Maven Central. These installs are additions, so you still need the Anthropic SDK package for your language.